Two friends compare notes. One is a paralegal at a firm juggling many clients, and she gets asked which case she is working on before a demand letter starts. The other works in a company's legal department and never sees that question. They want to know why.

The difference comes from matter workspaces in the cease-desist skill of Anthropic's ip-legal plugin (claude-for-legal repository). The skill checks `## Matter workspaces` in the practice-level `CLAUDE.md`. If `Enabled` is `✗`, which is the default for in-house users, it skips the matter machinery and uses practice-level context. If workspaces are enabled and no matter is active, the skill has Claude ask:

"Which matter is this for? Run `/ip-legal:matter-workspace switch <slug>` or say `practice-level`."

The paralegal can switch to a matter by its slug or answer `practice-level`.